**Who and what can reach an `assume_role` upstream**

An Amazon Bedrock upstream with `assume_role` in the Claude apps gateway (Claude Code v2.1.281 or later) is usable by every developer the gateway admits, unless it has a `groups` list. To limit which models a developer can use, set `availableModels` in a `managed` policy. A request for a built-in model name can still reach this upstream, and the gateway signs it with the same role. List the upstream last unless its account should also serve those models.